**Sessions in which Claude cannot exchange files with an app**

In an incognito chat, a scheduled task, or a Claude Code session started with Remote Control, Claude cannot send a file to a connected app or save one from it. The supported places are a chat in the new Claude experience (web, Claude Desktop, iOS, or Android) and Claude Code running in a terminal, in VS Code, or on the web. These boundaries belong to file transfers with connectors, which is in beta.